# Specification: failure handling for an EFS bucket replacement tool

**Purpose.** This Python tool moves a workspace from one customer-owned Amazon S3 bucket to another under Enterprise Frontier Safeguards (EFS, beta), using the Claude Admin API. "External Storage" means Anthropic's record of a bucket.

**R1. Order of operations.** The tool registers the new bucket, activates it, and sends the attach request with the new ID. It must never detach the old bucket beforehand, because new Sealed Safety Data can then go to Anthropic-managed storage.

**R2. Transcripts field.** If the workspace's `transcripts_storage` names the old bucket, the attach request also sets that field to the new bucket's ID.

**R3. Activation call.** The External Storage ID is the sole argument:

```python
client = anthropic.Anthropic()

storage = client.beta.organization.external_storage.activate(
    "estrg_01SDCCSbTxrXDpWc1phhtcfK"
)
print(f"status: {storage.status.type}")
```

Anthropic's checks run during the request. The tool proceeds only when the status is `available`.

**R4. Activation errors without a code.** The tool must not assume that `error.details.error_code` exists. A 400 response lacking it is what Anthropic returns on refusing the bucket's AWS account ID, bucket name or region. The tool prints `message` in full, since that text says what to do.

**R5. Attach errors.** The tool reads `error.details.error_code` to find the cause. For example, `storage_not_attachable` is returned when the bucket isn't activated or `external_storage_id` doesn't name External Storage in the organization.

**R6. Partial saves.** A request that fails with one of the documented attach codes changes nothing, with one exception: its `message` may list changes that were saved. The tool shows `message` to the operator on every failed attach instead of reporting "no changes" automatically.